Where a token is fetched from matters when testing a SPIFFE federation setup for the Claude API, because the SPIFFE Workload API attests the calling process. A VM or bare-metal check with `spire-agent api fetch jwt` has to run as the user or process that fits the registration entry's `unix:` selectors. A Kubernetes check belongs inside a pod that meets the entry's selectors and has the agent socket mounted; `kubectl exec` is one way in. An unattested host shell produces the most frequent verification error, `no identity issued`.